# Code review: an organization admin script in the Anthropic TypeScript SDK

The submitted script uses the Anthropic TypeScript SDK. Here `client` is an SDK client and `params` stands for each call's parameters.

```ts
await client.organization.workspaces.serviceAccounts.remove(workspaceID, { ...params }); // 1
await client.organization.rbacGroups.members.remove(rbacGroupID, { ...params });         // 2
await client.organization.complianceSettings.retrieve({ ...params });                    // 3
const approved: SpendLimitIncreaseRequest =
  await client.organization.spendLimits.increaseRequests.approve(requestID, { ...params }); // 4
```

**Line 1 passes the wrong ID.** On a workspace's service accounts, `remove` expects the service account ID first, as `retrieve` and `update` do. All three target /v1/organizations/workspaces/{workspace_id}/service_accounts/{service_account_id}. `remove` is the DELETE and returns `ServiceAccountRemoveResponse`, whereas `retrieve` (GET) and `update` (POST) return `ServiceAccountWorkspaceMember`.

**Line 2 repeats the mistake.** Removing a member from an RBAC (role-based access control) group starts with the user ID. The request is DELETE /v1/organizations/rbac_groups/{rbac_group_id}/members/{user_id}, and the result is `DeletedRBACGroupMember`. The group ID comes first only for `members.list` and `members.add`.

**Line 3 has an extra argument.** Reading compliance settings takes no arguments and sends GET /v1/organizations/compliance_settings. Parameters belong to `complianceSettings.update({ ...params })`, a POST to that path. Both calls return `OrganizationComplianceSettings`.

**Line 4 names the wrong type.** `approve` POSTs to /v1/organizations/spend_limit_increase_requests/{spend_limit_increase_request_id}/approve and returns `IncreaseRequestApproveResponse`. It is `deny`, which POSTs to the matching /deny path, that returns `SpendLimitIncreaseRequest`.

The corrected script:

```ts
await client.organization.workspaces.serviceAccounts.remove(serviceAccountID, { ...params });
await client.organization.rbacGroups.members.remove(userID, { ...params });
await client.organization.complianceSettings.retrieve();
const approved: IncreaseRequestApproveResponse =
  await client.organization.spendLimits.increaseRequests.approve(requestID, { ...params });
```